The Anthropic Cyber Defender Program Requirements (version 1.0, effective November 16, 2026) require a penetration test and a written threat model for a Constrained Offering at the Specialized Access tier of the Cyber Verification Program. The test is run by a qualified independent third party, or by an internal red team independent of the team that builds the offering. Anthropic provides the scope, which expressly includes attempts to obtain unconstrained model access, and all High and Critical vulnerabilities must be remediated before general availability. The threat model maps each foreseeable misuse vector to preventive and detective controls.